Having read what AWS says about Amazon Bedrock costs, a budget owner may also want the model maker's account of pricing for Claude on that service. Anthropic keeps those details in the Claude Platform documentation rather than on an AWS site. The heading to search for there is "Cloud platform pricing".